**`enduser.id` and `process.owner`**

`enduser.id` and `process.owner` are the two attributes that Claude Desktop on third-party (3P) uses for user attribution in its OpenTelemetry export. The app attaches them only to the data that it exports to the organization's own collector. They are absent from the telemetry bound for Anthropic, which is the small amount of operational data (crash reports and product analytics) that the app sends by default.